**Financial Analysis: a modeling plugin for Claude**

Financial Analysis is a plugin in the Claude marketplace. Its listing describes it as a set of core financial modeling and analysis tools and names six of them: DCF, comps, LBO, 3-statement models, competitive analysis, and deck QC. Several of these names are abbreviations. DCF stands for discounted cash flow, comps is short for comparable company analysis, LBO means leveraged buyout, and QC means quality control.

The listing also states the plugin's purpose as a set of activities. People use Financial Analysis to build DCF models, to run comparable company analysis, to structure LBOs, and to review financial models and pitch decks. The review activity therefore has two objects, models as well as decks.

Two of the listing's example prompts show what a modeling request looks like. The one labeled DCF Model reads:

"Build a discounted cash flow model for Tesla with a 5-year projection"

This request identifies the kind of model, a named company, and the length of the projection. The one labeled LBO Model reads:

"Structure an LBO for a $2B enterprise software company at 6x EBITDA"

Here no company is named. The target is described by a dollar figure and a sector, and the prompt adds a multiple of EBITDA (earnings before interest, taxes, depreciation and amortization). Both prompts are single sentences in ordinary language, and each opens with the verb that the listing uses for that activity: "build" for the DCF model and "structure" for the LBO.